Helen, a junior associate, is often handed loose sentences to "put in the privacy policy" with no hint of where they belong. Sometimes no existing heading fits, and she has to guess.

The policy-monitor skill of the privacy-legal plugin (GitHub repository anthropics/claude-for-legal), which compares practice with the policy and drafts fixes, removes the guess. When drafting, it tells Claude always to say which section to add the language to. If the right section doesn't exist, Claude is to say so and suggest creating it. The direct query template, used for one proposed practice, has a slot for the location:

```markdown
**Suggested language:**
> *Add to [section]:*
> "[Drafted text]"
```

Helen receives the text and its destination together. The skill doesn't edit the policy, so she passes the wording, and any proposed new section, to the reviewing attorney.